Spans emitted by the Claude API and by the Anthropic SDK use attributes defined in the GenAI semantic conventions of OpenTelemetry. A span is a single step in a trace, for example a tool use or a model request. Because of those attributes, an observability platform can recognize Claude's spans without extra setup, provided that the platform supports the GenAI semantic conventions.